Pattern 4, "Would it prove a famous open problem?", is one of the proof checks in the verifier patterns file of Anthropic's math-olympiad plugin. It specializes a claimed theorem to the most famous object in its class, such as ζ(s), the Ramsey number or the Collatz map, and asks whether the specialization settles a known open problem. To run it, the verifier finds the step that uses a generic property and asks whether ζ, or the canonical hard instance, actually has that property. The file states: "The gap is always where it doesn't."